**Web app lifecycle for a Zoom Contact Center app**

`zoomSdk.config(...)` is the first call in the web app path that the Zoom plugin's Contact Center runbook, in Anthropic's knowledge-work-plugins repository, sets out for a Zoom Contact Center app. The calls come in this order:

```
zoomSdk.config(...)
getEngagementContext()
getEngagementStatus()
```

After reading the engagement's context and status, the app subscribes to two events, `onEngagementContextChange` and `onEngagementStatusChange`. As a fourth and final step, it persists its state keyed by `engagementId`.